**Does turning on Check files mean my security server starts receiving entire uploaded documents?**

Only with a second setting. File checks are a beta part of Inference hooks for Claude Enterprise, and they cover only some uploads on claude.ai. For a covered file, your AI security server receives a file frame holding the file's metadata and sensitivity labels. The whole file is included only if an Owner turns on **Send file content**.

Little remains once your server gives its verdict. An upload that the check refuses isn't stored. The check keeps no copy of the file or of its file frame, and its own records contain no file name, no label and no content.